# The Command-Development Skill: Release History and Status

The command-development skill is one of seven skills in plugin-dev, a toolkit for building Claude Code plugins kept in Anthropic's GitHub repository `anthropics/claude-plugins-official`. It gives guidance on writing slash commands. Its README records the following stages.

**2025-01-15: v0.1.0.** This initial release contained basic command fundamentals, a reference for frontmatter fields (the YAML settings at the top of a command file) and 10 simple command examples. The release note called it "Ready for plugin-specific pattern additions."

**Marked as completed.** Three enhancements are checked off:
- Plugin command patterns, covering the `${CLAUDE_PLUGIN_ROOT}` environment variable, discovery and organization.
- Integration patterns, for coordinating agents, skills and hooks.
- Validation patterns, covering input, file and resource validation along with error handling.

**Marked as remaining and in progress.** Four enhancements were still listed as underway:
- Advanced workflows, meaning multi-step command sequences.
- Testing strategies, on how to test commands effectively.
- Documentation patterns, on best practices for documenting commands.
- Marketplace considerations, on publishing and distribution.

**Ongoing upkeep.** Updates to the skill follow six guidelines. SKILL.md, the core file, stays focused on fundamentals, while detailed specifications move to `references/`. New use cases get new material in `examples/`. Frontmatter is updated when new fields are added, wording stays in imperative/infinitive form throughout, and examples are tested to confirm they work with current Claude Code.